**Split view and New window in the Code tab**

**Split view** and **New window** are the two ways to open a second session (an independent conversation) in the Claude Desktop Code tab. Both are listed under **Open in** when you right-click a session. **Split view** places the session side by side with the current one, and its shortcut is to hold **Option** on macOS or **Alt** on Windows while clicking the session in the sidebar. **New window** gives the session a window of its own; hold **Cmd** on macOS or **Ctrl** on Windows and click the session.